# Support thread: "Our gateway wants the key in `X-Api-Key`"

**Developer:** We call the Claude API with the `ant` CLI through a company gateway, which looks for the key in `X-Api-Key`. How do I send that header?

**Reply:** By default the CLI puts your API key in the `Authorization` header. Extra headers come from the `ANTHROPIC_CUSTOM_HEADERS` environment variable, which needs the latest version of `ant`. Write each header as `Name: value` on a line of its own, and make one of the lines `X-Api-Key: <key>`. Afterward, unset `ANTHROPIC_API_KEY` and `ANTHROPIC_AUTH_TOKEN`, so that `Authorization` isn't sent as well.

```bash
unset ANTHROPIC_API_KEY ANTHROPIC_AUTH_TOKEN
ANTHROPIC_CUSTOM_HEADERS="X-Team: docs
X-Environment: staging
X-Api-Key: <key>" ant models list
```

**Developer:** That worked until I added `--profile`. Now the key line seems to vanish, and the gateway address that I set in `ANTHROPIC_BASE_URL` has no effect.

**Reply:** Both are expected. `--profile` selects a named profile for the command. Unless a key or token is piped to that command, its requests disregard `ANTHROPIC_BASE_URL` and any `X-Api-Key` or `Authorization` line in the custom headers. Give the gateway address with `--base-url`, or store it as the profile's `base_url`.

**Developer:** Another team uses Claude Models on Google Cloud (Anthropic managed). Can they tag requests with `X-Team` too?

**Reply:** No. On that platform the CLI ignores `ANTHROPIC_CUSTOM_HEADERS`, so custom headers aren't available there.